The whole-application user profile is the approach for a non-promptable offering under Enterprise Frontier Safeguards (EFS) for customer traffic (beta), provided the company serving Claude holds the key and bucket. Non-promptable means end users can't send open-ended prompts and get open-ended output. On Claude Platform, this combination has no customer eligibility check, so one user profile, an API record that identifies the application's requests, serves the entire application. On a cloud platform, Claude Platform on AWS included, the company asks its account team first.